Claude for Financial Advisors was described by a customer quoted on Anthropic's page for the product as "the first thing I've seen that sits on top of the whole stack and does that work across it, with the compliance controls we need built in." The work in question was updating the CRM (customer relationship management system) and assigning tasks. The customer did not want their CFPs (certified financial planners) spending hours every week on it.